**Q: A colleague told me that Anthropic's approach to agent safety rests entirely on the model's built-in safeguards. Is she right?**

A: No. Anthropic describes protection for agents as layered, and safeguards inside the model are only where it starts. Claude Managed Agents, Anthropic's APIs for building and deploying agents, and NVIDIA OpenShell, NVIDIA's open source secure runtime, add limits that sit outside the model and apply to what the agent does. According to Anthropic's September 28, 2026 post, each layer is designed to enforce its limits independently, so protection doesn't depend on any single layer. The layers are also modular, which means a company can adopt the ones that fit its setup.